`builtinBrowserClientCertificateHosts` is a string array in Claude Desktop on 3P (third-party deployments), available since 5.11492.0. A listed site that requests a client certificate in the built-in browser or a preview pane receives the first matching one from the device's store, with no prompt. Unset means no sites. Unlisted sites get no certificate from these panes, which also make no background requests to a host you declared unless an entry names it. Only machine-wide device management can set the key: a bootstrap server's value is ignored, and one from per-user Windows policy or the local configuration file is shown but not applied. Changes apply at the next start.